**Prompt caching belongs to the native Claude API**

Prompt caching, part of the full Claude API feature set, is missing from the OpenAI SDK compatibility layer, the feature that lets official OpenAI SDKs send requests to Claude. The layer lists it among its limitations as unsupported. An application that needs prompt caching has to make its calls through the native Claude API rather than through an OpenAI SDK.